**No-text responses and Claude Opus 5.6**

A no-text response is a Messages API response that contains no text for your code to read. When you migrate to Claude Opus 5.6, make your code handle this case if the model answers through a tool. The step doesn't depend on where you start: it is the same for Claude Opus 5.5, the earlier Opus models back to Claude Opus 4.1, and Claude Sonnet 5, 5.5 and 5.6.